# Decision Guide: Where to Run the Research Desk

The Research Desk, Anthropic's Claude Managed Agents workshop app in anthropics/cwc-workshops, depends on a component called the orchestrator, and that component determines which hosting fits.

**What the orchestrator does.** Found in `src/lib/orchestrator.ts`, it watches the session of the head of research, the agent the user chats with, from the server side. When the head calls its custom tool `dispatch_analysts`, the orchestrator answers through the `requires_action` mechanism. It does so by fanning out one analyst session per ticker with bounded concurrency, using `src/lib/analysis.ts`.

**If you are considering serverless hosting,** note that the app is intentionally not aimed at it. The orchestrator is a long-lived in-process watcher.

**If you are following the quickstart,** `npm run dev` serves the app at http://localhost:3100.

**If you want a long-lived deployment,** build and run the container:

```bash
docker build -t research-desk . && docker run --env-file .env -p 3100:3100 -v desk-data:/srv/research-desk/data research-desk
```

The command reads environment variables from `.env`, publishes port 3100 and mounts the `desk-data` volume at `/srv/research-desk/data`.

**Why the design looks this way.** The workshop's README states that its point is the fan-out/fan-in shape of long-running agent systems: "many sessions, one durable body of knowledge". A long-lived server that holds the credential orchestrates those sessions. The app's server runs the fan-out, and the README says that it continues with the user's laptop lid closed.